**Which jobs to move to a smaller model**

Jobs that need little reasoning are the ones the Claude Cookbook recommends sending to a smaller Claude model for speed. Assuming that smaller or cheaper means faster can mislead: at medium effort in results published November 2, 2026, Sonnet 5.5 finished sooner than Haiku 5.5, and both were less accurate than Opus 5.5. Since accuracy and task time shift with each pairing of model and effort level on the Claude API, the way to decide is to compare those settings on your own eval.